**Q: Looked for cost reports under `client.beta.organization` in the Claude Python SDK after the August 2026 Admin API release. Not there? Also, which env var for auth?**

They weren't included. When the Admin API arrived in the `ant` CLI and the SDKs on August 26, 2026, usage and cost reports remained curl-only. So did the Claude Enterprise user-management endpoints and the Claude Enterprise analytics endpoints.

For the Admin API calls that the CLI and SDKs do support, such as members, workspaces, and API keys, there are two credential options, each with its own environment variable:

| Credential | Variable |
|---|---|
| Admin API key | `ANTHROPIC_API_KEY` |
| OAuth token with `org:admin` | `ANTHROPIC_AUTH_TOKEN` |

An Admin API key goes in `ANTHROPIC_API_KEY`, while `ANTHROPIC_AUTH_TOKEN` holds the OAuth token. The `ant` CLI and the SDKs read the same two variables.